**Installing a local MCP server in one click**

A developer who has written a local MCP server can give Claude Desktop users a one-click install, comparable to adding an extension to a web browser. The server and its `manifest.json` go together into one zip archive, and Claude Desktop installs that archive as a desktop extension. This packaging format is called an MCP Bundle, or MCPB, and its files end in `.mcpb`.